**Editing pass: four corrections to a draft wiki paragraph on MCP tunnels**

The draft describes our MCP tunnel on Claude Platform, a research preview feature that needs requested access. For new readers: cloudflared is the tunnel connector, the proxy is Anthropic's routing component, and the tunnel edge is the set of Cloudflare servers that cloudflared dials.

*Draft: "The tunnel is outbound-only, so requests only leave our network."*
Reverse the conclusion. Only the connection is outbound: cloudflared opens it and it remains open. MCP requests use it in the opposite direction, from Anthropic toward our network.

*Draft: "mTLS protects the request from Anthropic to our server."*
Name both layers. Outer mTLS covers the leg from Anthropic's back end to the tunnel edge. Inner TLS, a second handshake inside the tunnel's plaintext WebSocket stream, reaches from Anthropic's back end to our proxy and terminates at the proxy.

*Draft: "Cloudflare runs the tunnel and decrypts traffic at the edge."*
Two errors here. Cloudflare operates the network, but Anthropic provisions and controls the tunnel. The edge and cloudflared see request and response payloads only as ciphertext, since we are the sole holder of the private key for the inner TLS server certificate. Within our network, payloads are first readable at the proxy.

*Draft: "cloudflared forwards requests to the MCP servers."*
A hop is missing. cloudflared delivers to the proxy on `localhost:8080`. The proxy ends inner TLS, confirms that the upstream IP is inside an allowed range, and passes the request to the upstream MCP server in our private network. Responses come back over the same hops in reverse order.